The requirements and design play in Claude Academy's AI-native SDLC playbook has two prerequisites. The first is a written intent.md file, which records what is being asked for. The second is the organization's brand, security, compliance and UX policies written as skills, so that Claude can apply them while producing the spec. For infrastructure, the playbook lists one item: a product owner with Claude access. That person does not need any engineering skill to run the play.